**Our admin controls plugins and I can't add the Design one. Am I stuck?**

*I wanted to run a competitive heuristic audit in Claude Cowork, and I assumed the Design plugin was required.*

It isn't required. When an admin manages plugins and the Design plugin isn't available to you yet, skip that step, because the heuristic audit prompt works in Claude Cowork without it.

The plugin is still useful once you get it. It speeds up design workflows including critique, design system management, UX writing, accessibility audits, research synthesis and dev handoff, from exploration through to pixel-perfect specs. It also comes with a ready-made `/design-critique` command for reviewing a screen.